**Briefing: playbook positions that the nda-review skill will look for**

*For counsel setting up the commercial-legal plugin from Anthropic's claude-for-legal repository*

The nda-review skill triages inbound non-disclosure agreements (NDAs) against the team's playbook, stored in `~/.claude/plugins/config/claude-for-legal/commercial-legal/CLAUDE.md`. The items below are among those the skill directs Claude to check against that file.

**Backup and archival carveout.** The question is whether the destruction/return clause makes an exception for standard backup and archival retention systems. Teams differ, as the skill notes: some require the carveout and will push to add it, while others accept an NDA without it. If the playbook is silent, Claude is told to ask.

**Residuals.** Such a clause allows the receiving party to use information retained in unaided memory. A playbook can say whether that is acceptable and on what conditions, for example narrow "unaided memory" wording as against a broader scope that reaches notes or copies. An unaddressed residuals question goes back to the user.

**Duration.** Three points are reviewed: initial term length, the post-term survival period for confidentiality obligations, and whether trade secrets are carved out for longer protection. A gap on any one of them prompts a question.

**Attorneys' fees.** Claude is told to look for fee-shifting provisions, identify them as mutual, one-sided or prevailing-party, and apply the playbook.

**Governing law.** This is measured against the `Governing law and venue` entry under `## Playbook`.

**After the triage.** The plugin's cold-start interview, run on first use, asks what someone should do with the output once an NDA triage is finished. The answer becomes a standing instruction at the end of every review.